**A conversation about a slow research agent on the Claude API**

**Junior engineer:** Users say the agent is quick most days, then a few tasks drag on. I listed every latency lever I could find, meaning every kind of change that can cut a wait. Shall we work down the list?

**Senior engineer:** Not yet. That complaint is about slow outliers. The typical wait and the slow tail respond to different levers, so the first job is learning why those tasks are slow.

**Junior:** Where would I see that without paying for test runs?

**Senior:** In our own timing logs, which are unbilled to read. They hold a timestamp per call and the `usage` object for each one. Roll them up per task, then look at the slowest tasks.

**Junior:** The main service has those logs. The small worker it calls has none. I could add timers to its request function.

**Senior:** Put timing code in the eval's runner, the harness that runs our quality tests. Since the worker has no logging of its own, timing code behind a flag is the other accepted place.

**Junior:** And my list?

**Senior:** Cut it down once we know the cause. Most levers won't earn a place on any one workload, so we choose by where the wait is. If it is the first request after a quiet spell, we consider pre-warming, a longer cache duration or keep-alives. All three are billed, and they gain nothing with steady traffic or a short prefix. If it is slow tools between calls, we consider timeouts, or running independent read-only calls concurrently.

**Junior:** So I drop the paid ones?

**Senior:** Keep any that fit and mark them as costing more. Bring me a few entries, each with its reason.